**Q: I assumed the `extend/` folder in anthropics/agent-sdk-workshop was the advanced track. Do I need to study more Agent SDK theory before I try it?**

No extra theory is needed, because the recipes in `extend/` introduce no new concepts. They build on the workshop's guided demo and its breakouts, the agents that live under `02-breakouts/`, and they apply patterns you have already seen there. What changes is that the components are your own: a new tool, a new sub-agent, or a breakout for your use case. If you completed the guided demo and breakouts, you have the background the recipes expect. For a refresher while you work, `docs/CHEATSHEET.md` puts every SDK pattern on one page.